# Forum thread: "My chat repeats itself and draws blank rows"

**Question.** I'm writing a Swift app with Claude for Foundation Models on the iOS 27 beta, with `.webSearch` in the model's `serverTools:`. Two things look wrong. While streaming, the same opening words appear again and again. Afterwards, when I draw the segments from the transcript, some rows are empty.

**Accepted answer.** Both come from how this beta package presents data through Apple's Foundation Models framework.

*The repeats.* `streamResponse(to:)` does not emit deltas. Each element is a snapshot that already contains everything produced so far:

```swift
let stream = session.streamResponse(to: "Summarize today's top science stories.")
for try await partial in stream {
  print(partial.content)
}
```

If you concatenate `partial.content`, you duplicate text. Replace the displayed string with the newest value.

*The blank rows.* Inside a `Transcript.Response` entry, a server tool call is represented by an empty text segment. Ask the entry about each segment before treating it as text:

```swift
for case .response(let entry) in session.transcript {
  for segment in entry.segments {
    if let activity = entry.claudeServerToolActivity(for: segment) {
      if case .webSearch(let search) = activity.content { print("Searched for \(search.query)") }
    } else if case .text(let text) = segment {
      print(text.content)
    }
  }
}
```

The order of the tests matters, since the placeholder would also match `.text`. `claudeServerToolActivity(for:)` gives back `nil` for any segment that is not a server tool call, so ordinary text falls through to the `else` branch and everything prints in its original order.

**Follow-up.** What is in `activity`?

**Reply.** It is a `ClaudeServerToolActivity`, one per server tool call. For a web search, `content` has the `query` plus the search results once they come in. To get all of them for the conversation at once, read `session.transcript.claudeServerToolActivities`.